A car-rental chatbot checks vehicle availability through a Python function, and the developer has wrapped the whole agent in a broad `try` block, afraid that one bad lookup will bring the conversation down.

With the tool runner, the beta Claude API SDK helper that executes tools and loops automatically, a failing tool doesn't need that guard. The runner catches the exception and, by default, sends Claude a tool result marked `is_error: true`, so Claude can respond appropriately. That result holds the exception's message. The Python SDK adds the exception's type as well, and the full stack trace is never part of what Claude receives. Since the message is what Claude reads, the developer should raise exceptions whose text explains which lookup failed and why.